A veterinary clinic owner kept his individual Claude account when he created the clinic's Team plan, just in case. Months later he works only in the clinic's organization, yet his Pro subscription is still active and the old account still shows up when he switches accounts. He wants to be left with one.

This is the expected result of upgrading separately. Declining the in-place upgrade, which would have converted his existing organization, created a separate Claude organization for the Team plan and left the individual subscription active.

To use only the Claude Team plan after upgrading separately, he needs to do two things: cancel his paid individual subscription and delete his individual Claude account. Both steps are required. Data isn't shared between separate accounts, so the chats and projects that stayed in his personal account aren't part of the Team organization, which matters before he deletes that account.